**Blocking an action from a Claude Code hook**

To prevent an action, a hook script in Claude Code writes its explanation to stderr and exits with code 2; that text is then used as the error message. Failing with some other nonzero code does not stop anything, because such errors are non-blocking and their stderr appears in verbose mode. A script that succeeds returns 0, after which its stdout is parsed for JSON or placed into context. These three cases make up the exit code convention for Claude Code hooks.